**The Oak National Academy plugin for Claude: an overview**

The Claude marketplace on claude.com lists a plugin from Oak National Academy. Its listing describes it in one line, "Free, national curriculum-aligned Oak teaching resources", and offers the option to add it to Claude.

Seven named components make up the plugin:

- `audit-sequence`
- `find-misconceptions`
- `oak-accessibility`
- `oak-curriculum-principles`
- `oak-curriculum-principles-mcp-enabled`
- `misconception-miner`
- `sequencing-auditor`

Two of the seven concern Oak National Academy's curriculum principles, of which there are six:

1. knowledge and vocabulary rich
2. sequenced and coherent
3. evidence-informed
4. flexible
5. diverse
6. accessible

The component called `oak-curriculum-principles` applies these six principles. Its similarly named companion, `oak-curriculum-principles-mcp-enabled`, works with the same six but adds a data source. According to the listing, it grounds the principles in Oak's live curriculum data, and it does so by using the Oak Curriculum MCP server. It is meant for occasions when someone is creating or reviewing a curriculum, a unit, a lesson or a resource.

The suffix `-mcp-enabled` is therefore the way to tell the two apart. The component without it is described as applying the principles, while the one with it is described as tying those principles to live curriculum data from Oak through the Oak Curriculum MCP server.